Whether video alpha mode is on reaches a Zoom Video SDK application on Windows as `bool isAlphaModeOn` in `onVideoAlphaChannelStatusChanged`. Multi-camera stream status and CRC device call status arrive through `onMultiCameraStreamStatusChanged` and `onCallCRCDeviceStatusChanged`. Sending and receiving files is tracked by `onSendFileStatus` and `onReceiveFileStatus`, both given a `const FileTransferStatus& status`; phone events by `onInviteByPhoneStatus` and `onCalloutJoinSuccess`; annotation by the three methods below. The partner-built Zoom plugin in Anthropic's knowledge-work-plugins repository places them all in the C++ callback interface `IZoomVideoSDKDelegate`.

```cpp
virtual void onAnnotationHelperCleanUp(IZoomVideoSDKAnnotationHelper* helper) = 0;
virtual void onAnnotationPrivilegeChange(IZoomVideoSDKUser* pUser,
                                        IZoomVideoSDKShareAction* pShareAction) = 0;
virtual void onAnnotationHelperActived(void* handle) = 0;
virtual void onCallCRCDeviceStatusChanged(ZoomVideoSDKCRCCallStatus status) = 0;
virtual void onVideoAlphaChannelStatusChanged(bool isAlphaModeOn) = 0;
```